A chess-coaching bot started returning 400 errors the day its developer added a field asking for US-only processing. The bot runs on a Claude Opus model earlier than 4.6, and the developer would like to stay in the 4 series.

The field is `inference_geo`, the data residency parameter that sets where inference runs. Older models do not support it, and a request that includes it gets a 400 error. Within the 4 series, four models are listed as supported: Claude Opus 4.8, Claude Opus 4.7, Claude Opus 4.6 and Claude Sonnet 4.6. Nothing in the Opus or Sonnet lines before 4.6 is on the list.

Switching the bot to `claude-opus-4-8`, `claude-opus-4-7` or `claude-opus-4-6` makes `"inference_geo": "us"` usable, at 1.1x the standard rate. Removing the field is the fix if the older model stays.